`anthropic-workspace-id` is a request header that carries a workspace ID on calls to the Claude API. An application using the Anthropic C# SDK sets it when its API key is a personal key or a service account key scoped to the organization. The C# SDK has a per-request option for selecting the workspace, described under "Select a workspace" on the Developer API keys page.